**6 auth methods and 9 meeting methods**

Six authentication methods and nine meeting methods are the virtual methods a developer must implement on version 6.7.2 of Zoom's Windows Meeting SDK. The figures come from zoom-meeting-sdk-windows, a skill in Anthropic's knowledge-work-plugins repository, which cautions that the requirements change between SDK versions. Anyone on a different release is advised to check the headers for required methods:

```bash
grep "= 0" SDK/x64/h/*.h
```

The skill's Interface Methods guide holds the details.